**Q: What are "compartment" and "trusted_service"? They show up in Claude Design membership events in our compliance feed, and I expected only users.**

Members of a Claude Design project aren't always individual people. In the Compliance API activity feed (`GET /v1/compliance/activities`), the `principal_type` field states what kind of member an event concerns, and it has three values:

- "account" is a user.
- "compartment" is a named access group.
- "trusted_service" is an authorized agent.

The same three values apply across the three membership activities: `design_project_member_added` when access is granted, `design_project_member_removed` when it is revoked, and `design_project_member_role_updated` when a role changes. One mapping in your code covers all of them.